**Zoom Phone SMS scopes in Zoom's classic OAuth model**

Anthropic's knowledge-work-plugins GitHub repository holds a Zoom plugin for Claude at `partner-built/zoom-plugin`. The plugin's OAuth skill includes a reference file, `classic-scopes.md`, that catalogs Zoom's classic OAuth scopes. Each entry gives the scope's name and a short description, and most also list the APIs associated with it. The file credits https://developers.zoom.us/docs/integrations/oauth-scopes/ for its content.

Across the Phone SMS, Phone voicemail and Recording families, the suffix of a scope name shows its reach. A scope ending in `:read` views your own data, and one ending in `:write` views and manages it. The `:read:admin` and `:write:admin` forms extend those two levels to all users, while `:master` views and manages the data of subaccounts.

The five SMS scopes show the pattern. `phone_sms:read` covers your Zoom Phone SMS information and `phone_sms:read:admin` covers that of all users, yet both carry an identical list of six APIs: Get SMS by message ID, Get user's SMS sessions, Get account's SMS sessions, Get SMS session details, List user's SMS sessions in descending order, and Sync SMS by session ID.

The write pair is narrower. `phone_sms:write` (view and manage your Zoom Phone SMS information) and `phone_sms:write:admin` (the same for all users) each list one API, Post SMS message.

The fifth scope, `phone_sms:master`, is described as "View and manage all sub accounts' Zoom Phone SMS information". Despite the word "manage", its four associated APIs are all Get calls: Get user's SMS sessions, Get account's SMS sessions, Get SMS by message ID, and Get SMS session details. Post SMS message does not appear in its list.